Aisha is a freelance developer finishing a video feature for a music teacher's iPhone app. She is tempted to fire off entering the session and beginning the video at the same moment, and she wonders whether such steps ought to overlap.

The Zoom plugin for Claude, built by a partner and kept in the anthropics/knowledge-work-plugins repository, addresses this in the iOS design guidance of its video-sdk skill. For a Zoom Video SDK iOS app it says: "Keep join/start/leave actions explicit and serial."

Explicit means that each of the three actions is a deliberate step in the code. Serial means that they run one at a time, in sequence. Aisha would write join, start and leave as separate actions and would not launch them together. In the plugin's architecture, those SDK calls come from the Session Store / Coordinator, the layer between the interface and the SDK.